**Q: Voltn connector: tool names for shares and for collecting files from outsiders?**

For shares, the Voltn connector's listed tools include `list_shares` and `revoke_share`. Collecting files is handled through deposit links, which the connector uses to request files from third parties. Three listed tools relate to them: `create_deposit_link`, `list_deposit_links` and `revoke_deposit_link`. The list also has `request_files_by_email`. These six names appear in the Claude marketplace listing for Voltn, a European file sharing and collaboration platform, which also says that links can be extended or revoked at any time.